Need more than a snippet to learn how Claude works with Apple's Foundation Models framework? A full command-line program exists that streams one chat turn to your terminal and, when started with `--search`, has server-side web search turned on for that turn. A macOS 27 host is required to run it. Find it in the `anthropics/ClaudeForFoundationModels` repository, which holds the beta Swift package Claude for Foundation Models, under `Examples/ClaudeExample`.